At least once a quarter is how often an investment thesis should be reviewed, and that holds even in stretches when nothing dramatic has occurred. The word "least" makes quarterly a floor rather than a fixed interval. This recommendation is one of the important notes in thesis-tracker, the skill for maintaining investment theses in Anthropic's anthropics/financial-services GitHub repository.